"Do I put all my shortcuts in one big file, or split them up?" asks Tomás, a web developer planning three tasks and two specialist helpers for a Claude Code plugin. The sample `code-quality` plugin, shown in the plugin-structure skill of the plugin-dev plugin (repository anthropics/claude-plugins-official), splits them. Each command is its own Markdown file in `commands/`, and each agent, a specialized helper such as a code reviewer, is its own Markdown file in `agents/`. The sample happens to have the same counts as his plan, three commands and two agents:

```
commands/lint.md
commands/test.md
commands/review.md
agents/code-reviewer.md
agents/test-generator.md
```

Following this pattern, Tomás writes five Markdown files, one per command or agent, and places them directly in those two directories with no subfolder for each.